Raising `--max-concurrent-calls` above its default of `1` lets the `ant` CLI worker for self-hosted Claude Managed Agents (beta) run several of a session's tool calls at once, under the same rules as in the SDK. At the default, calls execute one at a time. This poller allows three:

```bash
ant beta:worker poll --max-concurrent-calls 3
```

Adding an `--on-work` script makes the poller ignore the flag, which then goes on the `ant beta:worker run` command that the script starts.